# Choosing a LiteLLM version for a Claude for M365 gateway

Claude's Office add-ins can send their requests through an LLM gateway, a proxy that the organization runs between the add-in and the model provider. LiteLLM is one such proxy, and it can forward add-in traffic to Anthropic, Amazon Bedrock, Vertex AI or Azure. It is third-party software: Anthropic neither endorses nor maintains it and does not audit its security or functionality. Anthropic's example LiteLLM configurations are informational, may fall out of date, and are used at the organization's own discretion.

## Compromised releases

Three versions on PyPI contained credential-stealing malware: 1.82.7, 1.82.8 and 1.107.0. None of them should be installed. Docker users were exposed as well. For part of October 21, 2026, the LiteLLM images tagged `v1.107.0`, `latest`, `main-latest` and `main-stable` pointed to a compromised image.

A system counts as compromised if it installed one of those PyPI versions, or if it pulled or started one of those images that day. Before anything else runs on it, its operators should follow LiteLLM's steps for the March 2026 incident or the October 2026 incident. Those steps include rotating every credential that the system could reach.

## Pinning and upgrading

A gateway for the add-ins should run a current stable LiteLLM release, fixed to an exact version or image digest instead of `latest`. Staying current is the other half of the rule: upgrade when LiteLLM publishes a security fix, because known flaws exist in older releases, including ones that allow callers to run commands on the gateway host.